Tenants message a property-management app about leaks and broken heaters, and `claude-sonnet-5-6` drafts the replies. The developer wants automatic grading on every pull request, plus a subtler review of tone before releases, and must pick the model that acts as judge.

Three choices cover the range. `claude-haiku-5-5` is cheap and fast enough to run on every pull request. `claude-sonnet-5-6` is the balanced middle. `claude-opus-5-6` is worth its cost when the criteria are nuanced enough that a weaker judge would miss the point. The choice is the same for pointwise judging (scoring one output) and pairwise judging (picking between two).

One rule narrows the list: the judge should not be the exact model under test. Since this app runs `claude-sonnet-5-6`, that leaves `claude-haiku-5-5` for pull requests and `claude-opus-5-6` for the tone review.